# How to look up a Bedrock memory store in Terraform

These steps use `anthropic_beta_bedrock_memory_store`, a data source in the Anthropic Terraform provider, to read a memory store on Amazon Bedrock. A memory store is a named container for agent memories that a session uses once it is attached through `resources[]`. The provider is public beta software, so breaking changes may require you to update this configuration later.

**1. Install the provider.** Use `source = "anthropics/anthropic"`, the only official address, and run `terraform init`.

**2. Pass the store's ID.** `memory_store_id` is the single required argument. Replace the placeholder with a real ID of the form `memstore_...`.

```hcl
data "anthropic_beta_bedrock_memory_store" "example" {
  memory_store_id = "memstore_..."
}
```

**3. Decide whether you need `betas`.** This optional List of String adds values to the `anthropic-beta` header. If you leave it out, the header still carries `managed-agents-2026-04-01`, which is sent on every request, along with whatever `betas` the provider itself sets.

**4. Read the descriptive attributes.**

```hcl
output "store_name" {
  value = data.anthropic_beta_bedrock_memory_store.example.name
}

output "store_description" {
  value = data.anthropic_beta_bedrock_memory_store.example.description
}

output "store_metadata" {
  value = data.anthropic_beta_bedrock_memory_store.example.metadata
}
```

The first output is the human-readable name of the store. The second is free text about what the store contains, and it comes back as an empty string when no description was set. The third is a Map of String containing key-value pairs kept for your own use.

**5. Refer to the ID elsewhere.** The read-only `id` attribute returns the memory store ID that you supplied in step 2.